**Beginner here! I called Claude from Python and `response.content` is a list, not a string. How do I get the words out?**

A Claude Messages API response holds its content as blocks, and each block has a `type`. Look for the first block whose type is `"text"` and read its `text` attribute:

```python
text = next((block.text for block in response.content if block.type == "text"), "")
```

The generator expression skips blocks of other types, and `next` stops at the first match. The second argument, `""`, is the fallback: when the response has no text block, you get an empty string. This line returns only the first text block, so any later text blocks are not included. Check `response.stop_reason` as well, since a value such as `max_tokens` means that the text was cut short.